The Clear Street Studio connector for Claude has a group of features that its marketplace listing calls "Holdings and P&L," where P&L means profit and loss. It gives users three views: custodial holdings, real-time holdings and P&L summaries. These views span the user's Clear Street accounts, and the user requests them by asking Claude in plain language.